**`outputStyle` in `~/.claude/settings.json`**

Setting `outputStyle` in `~/.claude/settings.json` makes an output style your default across projects in Claude Code. An output style is the set of instructions that defines Claude's role, tone, and response format. For example:

```json
{
  "outputStyle": "Concise"
}
```

A project's own settings files take precedence over this value, so the default applies where a project has not set a style of its own. Write the style name with matching letter case.